**I'm new to our compliance team and trying to get my head around this. My understanding is that browser work with Claude can now be reviewed alongside Cowork and Claude Code. Have I got that right?**

Yes, that is how Anthropic describes it. In its September 18, 2026 changelog, Anthropic wrote: "Work people do with Claude in the browser can now be part of the same compliance review as Cowork and Claude Code." What makes this possible is that the Compliance API's local session endpoints return transcripts of Claude in Chrome sessions. Two conditions came with the announcement: the capability is in beta, and it is offered to Claude Enterprise organizations.